**I thought Claude Code's `@` file picker never shows gitignored files, but one just popped up when I typed `./`. Bug?**

That's expected. The `respectGitignore` setting controls whether the `@` file picker leaves out files matching `.gitignore` patterns. It's a Boolean, defaults to `true`, and can go in any settings file. With `true`, the picker's search skips untracked files that match those patterns, but the picker can still suggest an ignored file, such as when you type a path that starts with `./`. So the default isn't a guarantee that ignored files never appear.

If you want the opposite behavior, where the picker includes files that match `.gitignore` patterns, set it to `false`:

```json
{
  "respectGitignore": false
}
```